A public library's help-desk chat has to check whether a book is on the shelf. The catalog vendor hosts a remote service for that lookup. The developer has the address but no way yet to say which of its actions Claude gets.

The vendor's service is a Model Context Protocol (MCP) server, so the MCP connector, a beta feature of the Messages API, fits. The address goes in `mcp_servers`. The choice of tools goes in an MCP toolset, an entry in the `tools` array. Two fields are required: `type`, set to `mcp_toolset`, and `mcp_server_name`, which has to match a `name` in `mcp_servers`. The fields `default_config`, `configs`, `cache_control` and `tools` are optional. In Python with Claude Opus 5.6:

```python
client = anthropic.Anthropic()

response = client.beta.messages.create(
    model="claude-opus-5-6",
    max_tokens=1000,
    messages=[{"role": "user", "content": "Is Middlemarch on the shelf?"}],
    mcp_servers=[
        {
            "type": "url",
            "url": "https://example-server.modelcontextprotocol.io/sse",
            "name": "library-catalog",
        }
    ],
    tools=[{"type": "mcp_toolset", "mcp_server_name": "library-catalog"}],
    betas=["mcp-client-2025-11-20"],
)
```